**Schema unchanged for months, now rejected**

*Hi all, fairly new here. I inherited a project whose schemas work on Claude Opus 5.5. On Claude Opus 5.6 they get a 400 before any output appears. Where do I even look?*

Scan the schemas for keywords that aren't part of JSON Schema. `nullable` is a typical one. Claude Opus 5.6 returns a 400 error for most such nonstandard keywords, and this holds whether the schema is used for structured outputs or for strict tool use.

A keyword having worked on Claude Opus 5.5 is no evidence that it's standard, because that model accepts some that Claude Opus 5.6 rejects. Remove each nonstandard keyword or replace it, then resend the request.